The shopping agent in Anthropic's commerce-agents reference implementation splits its instructions between a system prompt and five skills. The prompt holds grounding, cart and checkout semantics, presentation rules and product search. The skills cover the rest, the long tail of features: search-discovery, purchase-research, planning-goals, customer-care and memory-personalization. Anthropic describes this split in "A guide to the anatomy of effective commerce agents."